`defaultState` on a `managedMcpServers` entry in Claude Desktop on 3P sets whether an MCP connector starts `on` or `off` for each person, and it also affects connectors that are already deployed. Adding `off` to a connector already in use turns it off for all users who have not switched it on themselves, and scheduled tasks are included. The setting has one exception in scope: it does not apply to a plugin's server that matches the entry.

```json
"defaultState": "off"
```